**What the Claude mobile app does, and what needs the Mac**

Between site visits, Lucia, a landscape contractor, wants Claude on her phone to write a quick email to a supplier, put an appointment on her calendar and then summarize a long text exchange with a client into a note.

The first two jobs fit the Claude mobile app. On iOS or Android, Claude can connect with the device's system apps to draft messages, emails or calendar events and to find locations, directly from a conversation.

The third job belongs elsewhere. The mobile app drafts new messages, but reading an existing Messages thread and writing the Apple Note runs through the Claude desktop app's extensions on a Mac, namely "Read and Send iMessages" and "Read and Write Apple Notes". Lucia drafts the email and calendar event on her phone and saves the thread summary for when she is at her Mac.